**Q: Where do I sign Anthropic's DPA? I can't find a signature step for Claude for Work.**

Acceptance happens through Anthropic's Commercial Terms of Service. When you accept those terms, you also accept the Data Processing Addendum (DPA), because the addendum is automatically incorporated into them. This holds for Anthropic's commercial products, including Claude for Work and the Claude API. A customer who has accepted the Commercial Terms has therefore accepted the DPA in the same act.

The answer changes if you access Claude via a third-party platform or service provider. Your use of Claude in those cases is governed by that platform's terms of service instead.